**Organization policy changes in Claude Approvals: steps before and after**

Changing the config repository or turning off the **Organization policy** in Claude Approvals comes with cleanup steps.

Before the change:

1. Remove each `"@name"` (shared local) and `org/<name>` (shared classifier) reference to the current config repository from your repositories' policy files, unless the new config repository defines the same name.
2. In each repository that will be left with no rules, check how GitHub treats stale approvals and stop requiring the **Claude Approvals** check.

After the change, dismiss Claude's approving reviews on open pull requests in each repository left with no rules.